**A Claude apps gateway that won't start after a label change**

A Claude apps gateway older than Claude Code v2.1.321 fails to start when its Claude Desktop settings contain the sensitivity label list for the local Microsoft 365 connector. All replicas therefore need v2.1.321 or later first. Two more rules apply to gateway policies: `managedMcpServers` goes in as a YAML list rather than a single quoted string, and each policy with a Microsoft 365 entry needs its own copy of the labels. The field that carries those Microsoft Purview labels is `sensitivityLabels`.